# Review Checklist: The SQL Rules Behind `/write-query`

At its query-writing step, the `/write-query` skill of the Data Analyst plugin (in Anthropic's anthropics/knowledge-work-plugins repository) gives Claude a set of best practices. Rephrased as questions, they can be checked against a finished query.

**Structure**

- When the query has multiple logical steps, does it use CTEs, the named steps written in WITH clauses, for readability?
- Does each CTE hold one logical transformation or one data source?
- Are the CTE names descriptive, in the manner of `daily_signups`, `active_users` or `revenue_by_product`?

**Columns and filters**

- Is a production query free of `SELECT *`? The skill says never to use it there and to specify only the needed columns.
- Are WHERE clauses pushed as close to the base tables as possible, so that filtering happens early?
- Are partition filters used where they are available, date partitions especially?

**Subqueries and joins**

- Where a subquery has a large result set, is `EXISTS` preferred over `IN`?
- Is each JOIN the appropriate type, with no LEFT JOIN standing where INNER JOIN is correct?
- Has a correlated subquery, one that refers to the outer query, been avoided wherever a JOIN or a window function works?
- Has the risk of an exploding many-to-many join been considered?

**Readability**

- Do comments explain the "why" for non-obvious logic?
- Are indentation and formatting consistent?
- Do table aliases use meaningful short names, not just `a`, `b`, `c`?
- Does each major clause sit on its own line?